**Q: Is the `mcp-tunnel` Secret disposable? A colleague says MCP tunnel setup regenerates everything, so we could delete it before the retry. We're on Claude Enterprise with Argo CD.**

A: Keep it. On both Helm and Argo CD, the `mcp-tunnel` Secret can hold a certificate authority (CA) that is already on the tunnel, and setup keeps that CA when it runs again. Your colleague's assumption that setup always starts fresh doesn't hold.

Docker Compose has the same warning for a different location: keep the `data/` directory, which can also hold a CA already on the tunnel.

If your install uses an install name other than `mcp-tunnel`, read that name in its place when you work out which Secret to preserve.